The number in a Model Context Protocol (MCP) error shows which group it belongs to under specification 2026-07-28. A value from `-32020` to `-32099` sits in the sub-range reserved for the MCP specification. One from `-32000` to `-32019` is in the legacy sub-range. Those two together are MCP's partition of the range JSON-RPC 2.0 sets aside for implementation-defined server errors. A value of `-32700`, or `-32600` through `-32603`, is a standard JSON-RPC 2.0 error code, which MCP uses for general protocol failures.